# Questions and answers: how Claude Code flags relate to settings and environment variables

**I have a `model` setting and `ANTHROPIC_MODEL` exported. Which model does `claude --model opus` use?**
The one named by the flag. `--model` overrides both for the current session. Its value can be an alias like `sonnet`, `opus`, `haiku` or `fable`, or a full name, as in `claude --model claude-sonnet-5`.

**My settings file sets `defaultMode`. Can one session start differently?**
Yes. `claude --permission-mode plan` begins in the `plan` permission mode and takes priority over `defaultMode`. The other accepted values are `default`, `acceptEdits`, `auto`, `dontAsk`, `bypassPermissions`, and `manual`, an alias for `default`.

**Does `bypassPermissions` work with `--restricted`?**
No. Restricted mode, meant for evaluation harnesses and available in v2.1.248 or later, refuses `bypassPermissions` along with new cloud sessions. It also limits built-in file tools to the working directories plus some of Claude Code's own files.

**Which settings does a `--restricted` run read?**
Managed settings and whatever you supply with `--settings`, and nothing else.

**How do I make a session controllable from claude.ai or the Claude app?**
Launch it with `--remote-control` (`--rc`), which opens an interactive session with Remote Control enabled. You may supply a name: `claude --remote-control "My Project"`.

**Where does a name like `myhost-graceful-unicorn` come from?**
It is auto-generated for a Remote Control session with no explicit name, and the prefix defaults to the machine's hostname. Either `--remote-control-session-name-prefix <prefix>` or the environment variable `CLAUDE_REMOTE_CONTROL_SESSION_NAME_PREFIX` replaces that prefix.